Before upgrading an application past the 4.6 generation of Claude models, a developer should know that the fixed thinking budget does not come along and cannot be restored on the new model. If results under adaptive thinking differ from what a budget produced, the depth control to adjust is `output_config.effort`. Sending the old Python SDK argument below to Claude Opus 5.6, or to any Claude 4.7 or later model, produces a 400 error from the Claude API:

```python
thinking={"type": "enabled", "budget_tokens": 10000}
```

The rejected value is `"enabled"` in `thinking.type`, which selects extended thinking and its `budget_tokens` budget.